Carlos rents an apartment with an awkward gap under the window. He owns a saw and a drill, has no 3D printer, and assumes that Claude's object design tools are only for people who print in plastic.

Claude 3D Builds works for him anyway. The feature, in beta on Pro, Max, and Ultra plans, doesn't require a 3D printer, because Claude can also help build a design with other materials, including printable templates. Carlos states his tools in the request: "Use 3D Builds to design a low bookshelf that fits under my window, 48 inches wide and 28 inches tall. I have a saw and a drill. Include a shopping list and assembly steps." The design's Build it view then shows the parts he needs and can include files for making them.